`org_claude_code_managed_settings_assignments_updated` is a Claude Compliance API activity type meaning that an organization's assignment list for Claude Code group-based managed settings was replaced. That list has two parts. One is a ranked mapping from user groups to settings profiles. The other is an optional catch-all profile, which covers users who belong to none of the listed groups. The activity is listed by `GET /v1/compliance/activities`.